An interactive fiction studio keeps an internal wiki with one row per Claude model and a link to Anthropic's detailed write-up of it. The developer filling in the table has six rows for Claude Fable and Claude Mythos versions but can locate only three documents.

Three is the right number. These write-ups are system cards, Anthropic's detailed documentation of Claude models, and for versions 5.2, 5.1 and 5 the Fable and Mythos models share one card per version:

- Claude Fable 5.2 and Claude Mythos 5.2: https://www.anthropic.com/document/claude-fable-5-2-mythos-5-2-system-card
- Claude Fable 5.1 and Claude Mythos 5.1: https://www.anthropic.com/claude-fable-5-1-mythos-5-1-system-card
- Claude Fable 5 and Claude Mythos 5: https://www.anthropic.com/claude-fable-5-mythos-5-system-card

Each link goes in two rows of the wiki. Only the 5.2 address contains the `/document/` segment, so the developer should copy the URLs exactly.